**Q: What output formats can `ant` print, and which ones give me indented JSON?**

The `--format` flag of `ant`, the Claude API's command-line tool, takes seven values: `auto`, `json`, `jsonl`, `yaml`, `pretty`, `raw` and `explore`. For example:

```bash
ant models retrieve --model-id claude-opus-5-6 --format yaml
```

```yaml
type: model
id: claude-opus-5-6
...
```

Indented JSON comes from `auto` and `json`. The name `pretty` can mislead: that format draws a box around the response for a person to read, and what it prints isn't JSON, so keep it away from JSON parsers. Of the rest, `jsonl` puts each list item on one line of JSON, `raw` prints the response body's raw JSON bytes, and `explore` opens an interactive browser for the response.